Two sets of packaged Claude instructions sit on the desk of a parking-garage software developer. One, for occupancy summaries, was written this morning. The other, for monthly permit reports, has been in service for a season. She wonders whether both should be checked the same way.

Both are Agent Skills on Claude Platform, and each is exercised by "Claude B," a Claude instance with the Skill loaded. The inputs differ. The new Skill goes to a fresh instance with related use cases, and she watches whether it finds the right information, applies rules correctly and completes the task. The established Skill is improved through real workflows: Claude B receives actual tasks, such as this month's permit report, not test scenarios. She records where it struggles, succeeds or chooses unexpectedly, then takes those notes to "Claude A," the instance that helps refine the Skill.